Fine-tuning is a popular technique for improving model performance. It works by creating a customized version of a model, which is trained to excel at highly tailored workflows. Anthropic gave this description in its July 10, 2024 article announcing that customers could fine-tune Claude 3 Haiku in Amazon Bedrock with their own training data.